**Q: I saw FXMacroData mentioned as something you can add to Claude. What is it, and what does it claim to give you?**

FXMacroData is a plugin listed in the Claude marketplace, aimed at macroeconomic and foreign exchange (FX) research. Its listing describes it this way: "Official economic data, release calendars and actual release times, with source-linked charts, release replays and FX backtests." According to that description, the plugin covers the economic data itself, the calendar of releases, and the times at which releases actually came out. It also names three further features: charts linked to their sources, replays of releases, and backtests on FX. The plugin bundles a connector, three skills and six slash commands.